Writing a million tokens to the cache on Claude Opus 5.5 costs more than the $4 charged for a million ordinary input tokens: $5 for the 5-minute cache write, or $8 for the 1-hour cache write. Reading a million tokens back costs far less, at $0.20. A prompt shorter than 512 tokens is below the model's minimum cacheable length and doesn't qualify. These prices and that threshold belong to prompt caching on `claude-opus-5-5`.